**Q: On Claude Fable 5.2 I need `search_database` called for every question, but naming it in `tool_choice` gets a 400. What's the working recipe?**

Claude Fable 5.2 rejects the forcing values `any` and `tool`, as do Claude Fable 5.1, Mythos 5.1 and 5.2, Opus 5.5 and 5.6, and Sonnet 5.5 and 5.6. On these models, do four things:

1. Send `tool_choice` as `{"type": "auto"}`.
2. Name the tool in the prompt: "Use the search_database tool to answer."
3. Set `strict: true` on the tool definition. The arguments then stay valid against the tool's schema when `stop_reason` is `tool_use`.
4. Check the response for the call and retry if there is none.

Step 4 is required because `auto` leaves the decision to Claude. The `strict` flag governs the shape of the arguments; it does not make the call happen.